A made-up incident thread that walks from a bot alert to resolution serves as test material in oncall-kit, Anthropic's unmaintained reference implementation for putting Claude in a team's incident channel. In it, a `deploy-lag` alert dated 2026-07-05 is picked up by Kai Chen, who investigates, blames migration contention, reports the fix as "reordered" and closes at the 27-minute mark with "metrics back to baseline. resolving." The thread is labeled fictional, so its people, times and outcome describe nothing that actually happened. It is INC-2042, stored at `test-fixtures/corpus/threads/INC-2042.md`.